The "Flow Design" guidance in the command-development skill of Anthropic's plugin-dev plugin concerns how an interactive Claude Code slash command, one that asks the user questions through the AskUserQuestion tool, should sequence those questions. It makes five points. Questions follow a logical order, later questions use earlier answers, only what is needed gets asked, related questions are asked together, and the command indicates where the user is in the flow.